An attestation's end date in claude.ai Security posture is fixed at the moment of saving. An attestation is a person's recorded statement of how the organization stands on a security control, and Security posture sets its end date 90 days after the save. The person saving has one alternative, which is to save without an end date. An attestation saved that way has none.